# Troubleshooting: a Delete RBAC Group request does not succeed

**Applies to:** `DELETE /v1/organizations/rbac_groups/{rbac_group_id}` in the Claude API, which deletes an RBAC (role-based access control) Group. The endpoint belongs to the RBAC Groups API, so only Claude Enterprise organizations have it.

**Where the specific code is.** Open the response body and read `error.details.error_code`. That field holds the error codes particular to this endpoint. The HTTP status alone is not always enough to identify the failure, because two of the codes share a status.

| HTTP status | Value of `error.details.error_code` |
|---|---|
| 400 | `rbac_group_grants_owner_access` |
| 400 | `rbac_group_owner_access_unconfirmed` |
| 403 | `sandbox_egress_restricted` |

**The status is 400.** Check whether the code is `rbac_group_grants_owner_access` or `rbac_group_owner_access_unconfirmed`. Delete RBAC Group can return either one with status 400, so record the exact string.

**The status is 403.** Look for `sandbox_egress_restricted`, the endpoint-specific code that comes with HTTP 403.

**The failure matches none of the three codes.** Any method in the Claude API can also return the general HTTP errors, and Delete RBAC Group is no exception. A response without one of the codes in the table may be one of those general errors.

**The group came from an identity provider.** Check the group's source type. A value of `"scim"` means that an identity provider provisioned the group. As long as a directory is connected, such a group cannot be deleted via the API.